8am MyCase, the Claude marketplace plugin for 8am's MyCase legal practice management software, lists two actions that Claude cannot perform. Records can't be deleted through Claude, and payments can't be recorded or moved through Claude. The listing directs users to carry out those actions in MyCase itself. Claude can still review invoices and trust balances on request.